`cannot_sign_out_self` is one of the two HTTP 400 sign-out errors in the Claude platform's beta organization Users API. It indicates that the member targeted by Sign Out User (`POST /v1/organizations/users/{user_id}/sign_out`) is the same user that the API key or token belongs to.

```
error_code: "cannot_sign_out_self"
```